**Reference table: which `usage` bucket does resumed content land in?**

Resumable Messages (beta, header `resumption-2026-10-08`) lets one turn span several API requests. A *resuming request* continues the turn after a pause, and the *incomplete block* is the content block that was unfinished when the pause came. This table sorts the content of such a turn by how it is charged.

| Content | How it is charged |
|---|---|
| Output the model generates | Counts toward `output_tokens`, and never twice |
| Earlier output that the model sees on a resuming request | Billed as input |
| The incomplete block on a resuming request | Counts toward `input_tokens` |
| Complete blocks up to a cache breakpoint, with prompt caching | Count as cache writes or cache reads |
| Refused text that another model starts again | The output of both models is paid for |
| A resuming request refused after the API began replaying the incomplete block | The request's input plus any new output |

Three rows need a further note.

The first two rows describe the same text at different moments. A paragraph is charged as output when it is produced, and it is charged as input when a later resuming request shows it to the model.

The caching row does not promise a read. A 5-minute cache can lapse while a long response is still being generated, in which case the resuming request writes the prompt to the cache again.

The last row uses the rates for a refusal partway through the response. The refusal category does not change which rates apply.